Claude Code's built-in safety check is the fallback reviewer for Auto mode in Claude Desktop on 3P, including deployments on Amazon Bedrock. Claude Code runs Claude Desktop's sessions, and its built-in check reviews Claude's actions when the model provider doesn't. The check has a fixed end: February 16, 2027, at 10 AM Pacific Time (18:00 UTC). That date applies to all organizations.